**Can Claude in Chrome catch up on a week of unlogged calls?**

*Confession: I haven't logged a thing in Salesforce since last week, and pipeline review is Monday. Does Claude's call logging only work for today's meetings?*

It works for a backlog as well as a single day. Claude in Chrome can process multiple days of external meetings at once, reading them from Google Calendar, matching attendees to Salesforce contacts and drafting the activity logs. Ask for the range you need:

```
I've fallen behind on logging. Can you do this for all my external meetings from the past week? I'll review everything before our Monday pipeline meeting.
```

You still supply notes on what was discussed, and you review the drafts before Claude creates the records.